Tomasz, an infrastructure engineer, wrote a script to see which token issuers his Anthropic organization has configured. He reused the Admin API key from his other administrative scripts, and the call does not work.

The credential is the problem. List Federation Issuers (`GET /v1/organizations/federation_issuers`), a beta organization endpoint of the Claude API, does not accept Admin API keys. It requires an OAuth access token that carries the `org:admin` scope. Such a token can come from two places. The first is this login command:

```bash
ant auth login --scope org:admin
```

The second is a workload identity federation rule. Whichever route Tomasz picks, his script sends the OAuth access token as the bearer credential in the `Authorization` header in place of the Admin API key.